An engineer on a recruiting tool sees Claude Opus 5.6 refuse a request because of the label on the MCP server that holds job listings. Each screening session starts a fresh conversation, so there is no history to carry. He edits the label in the server list and wonders whether that is enough.

It takes a second edit. With the MCP connector, the feature that links a request to MCP servers, a rejected server name must be renamed in two places for new conversations: `mcp_servers` and `tools`. The field names vary by SDK. The server list is `mcpServers` in Java and PHP, `McpServers` in C#, and `MCPServers` in Go. The tools list is `Tools` in C# and Go.

For the new name, a short string of ASCII letters, digits, hyphens, and underscores, such as `example-mcp`, is a form that Claude Opus 5.6 accepts.